**How to make Claude Max, Ultra, or Team API credits last the month**

The Claude API credits included with these plans arrive once per billing cycle (monthly on annual plans). Two things mainly determine what an application costs: which model it calls and how often it runs. Work through the steps below to use fewer credits.

1. **Match the model to the task.** Choose a model separately for each job the application performs.
2. **Cache repeated context.** When requests share the same context, use prompt caching for that part.
3. **Batch work that can wait.** The Message Batches API suits jobs that need no immediate response, and it costs 50 percent less. A nightly job that labels support tickets is a typical candidate.
4. **Watch the spend.** The Cost page in the Claude Console, `platform.claude.com/spending/cost`, tracks it. Check pricing alongside it.
5. **Keep the spend cap in view.** An organization has a monthly spend cap, and usage paid for with included credits counts against it. The cap starts over on the first day of each calendar month, which may differ from the date the credits refresh.
6. **Know what follows the last included dollar.** With purchased credits in the organization, requests carry on and draw from those. If auto-reload is on, it adds to the purchased balance. Organizations invoiced through Anthropic sales are billed as usual for usage beyond the included credits.